**`parent_tool_use_id` and `agent_id` in the TypeScript Claude Agent SDK**

`parent_tool_use_id` is a field on messages streamed from `query()`. When it is set, the message originated within the context of a subagent, a separate agent instance spawned by the main agent. `agent_id` is a second field, carried by the assistant and user messages that a subagent produces. Its value equals the `task_id` on that subagent's `task_started` event and its other task events. `agent_id` requires TypeScript Agent SDK v0.3.292 or later.

```typescript
const msg = message as any;
if (msg.parent_tool_use_id) {
  console.log("  (running inside subagent)");
  if (msg.agent_id) {
    console.log(`  agent_id: ${msg.agent_id}`);
  }
}
```